**How to install a Claude for Legal plugin in Claude Code**

Claude for Legal is Anthropic's set of plugins for legal work, published in the GitHub repository anthropics/claude-for-legal. These steps follow the repository's QUICKSTART.md and apply to Claude Code, the version of Claude that runs in a terminal window.

**1. Add the marketplace.** Type `/plugin marketplace add ` with a space at the end. Drag the unzipped `claude-for-legal` folder onto the terminal window, which fills in the path, and press Enter. Typing the full path works too:

```
/plugin marketplace add /Users/you/Desktop/claude-for-legal
```

**2. Install the plugin.** The command has the form `/plugin install <plugin>@claude-for-legal`. For the privacy plugin:

```
/plugin install privacy-legal@claude-for-legal
```

You may be asked whether to install for this project only (project scope) or for all projects (user scope). QUICKSTART.md says to pick user scope. A project-scoped plugin is blocked from reading files outside the project folder, and most skills need to read your files. The guide adds that user scope grants no extra file access: the plugin can read only the files you explicitly point it at or those in the current directory. What changes is that it works from any folder.

**3. Restart.** Close Claude Code and reopen it. The plugin isn't live until the restart, and skipping it produces a "Command not found" error.

**4. Run setup before any other command.** Setup is an interview started with `/<plugin>:cold-start-interview`:

```
/privacy-legal:cold-start-interview
```

Allow 2 minutes for the quick start or 10-15 minutes for the full version. A "Run setup first" message means the interview hasn't been run yet.